Consult rate describes how often the executor, the cheaper Claude model running an agent loop, turns to its advisor, the frontier Claude model it can ask about hard decisions. This rate is the fragile part of the advisor pattern. Lowering effort can take a pairing from consulting on most tasks to consulting on almost none. At that point the pairing scores below the executor model running alone, so the second model has stopped earning its place in the architecture.